**Q: What replaces `tool_configuration.enabled` in Claude's MCP connector?**

`default_config.enabled` does. The old boolean sat inside an `mcp_servers` entry in the deprecated `mcp-client-2025-04-04` version of this beta Messages API feature. After migrating to `mcp-client-2025-11-20`, the switch lives on the MCPToolset, which is the `mcp_toolset` object in the request's `tools` array.

Old form, in the server definition:

```json
"tool_configuration": {"enabled": false}
```

New form:

```json
"tools": [
  {
    "type": "mcp_toolset",
    "mcp_server_name": "example-mcp",
    "default_config": {"enabled": false}
  }
]
```

So a server you had switched off with `tool_configuration.enabled: false` is now expressed as a toolset with `default_config.enabled: false`, and the old field is removed from `mcp_servers`.